A museum's lone IT person has the basic lookups working on a catalogue server for an AI agent and wonders which extras are worth checking before launch. It runs locally as a subprocess.

For MCP (Model Context Protocol) servers already on v1 of `@modelcontextprotocol/sdk`, the Node/TypeScript guide in Anthropic's mcp-builder skill (anthropics/skills repository) lists four advanced-feature checks, which count only where applicable:

- Resources, meaning data exposed by URI, are registered for appropriate data endpoints.
- An appropriate transport, stdio or streamable HTTP, is configured.
- Notifications are implemented for dynamic server capabilities.
- The code is type-safe with the SDK interfaces.

The guide matches stdio to subprocess integration and streamable HTTP to remote access, so stdio fits here:

```typescript
import { StdioServerTransport } from "@modelcontextprotocol/sdk/server/stdio.js";

const transport = new StdioServerTransport();
await server.connect(transport);
```

It also says to use notifications sparingly, only when capabilities genuinely change.